**Versions for plugins from a marketplace hosted on claude.ai**

A marketplace is a catalog of plugins that Claude Code can install from, and a marketplace can be hosted on claude.ai. For a plugin from such a marketplace, Claude Code treats the version that claude.ai records for the plugin as its version. The `version` field in the plugin's manifest isn't read in this case, unlike marketplaces added by source, where the manifest's `version` normally comes first.